To see an agent's response from its very first event, a client has to be listening before the agent has anything to respond to. A Claude Managed Agents (beta) event stream, served over Server-Sent Events, picks up only what occurs once the connection is open. The TypeScript below gets this wrong; `sendMessage` and `openStream` are illustrative helpers for posting a message and opening the stream.

```ts
// Wrong - events emitted before the stream opens never arrive on it
await sendMessage(sessionId, text);
const stream = await openStream(sessionId);
```

Awaiting `openStream(sessionId)` on the first line and `sendMessage(sessionId, text)` on the second fixes it. That pattern is called stream-first ordering.